Market researchers upload thousands of open-ended answers to a survey-analysis product and pay for the Claude usage themselves. The product's developer wrote a guard that pauses big jobs midway, fearing that costs would roll over to the vendor if a researcher's account stopped paying.

That rollover doesn't happen with Linked billing, the Claude API beta that charges requests to a customer's own Claude organization. When `billing_policy` has `bill_to` set to `"user_profile"`, the API does one of two things: it bills the customer, or it refuses the request. It never switches the charge to you.

The job runner should handle refusals instead. On `/v1/messages`, the reason is a code in `error.details.error_code`, such as `user_profile_billing_not_authorized`, `user_profile_not_billable` or `linked_organization_spend_limit_reached`. The runner can branch on that value to decide whether to resend or to tell the researcher what went wrong.